**Internal distribution versus public listing of a Claude plugin**

An organization that wants only its own members to have a plugin it built can distribute it without making it public. On a Team or Enterprise plan, adding the plugin through organization settings on claude.ai gives it to members while keeping it private to the organization. An organization that wants the plugin listed publicly follows a different process: it publishes the plugin to the directory.